Priya runs operations at a mid-sized logistics firm, and every time she wants a number about the business she has to wait for someone in finance to pull it from the planning system. She would rather ask the question in plain words and get the figure back.

If her company plans in Abacum, there is a plugin for that. Abacum is listed in the Claude marketplace at claude.com/marketplace/plugins/abacum-ai. According to the listing, the plugin lets a user ask Claude about their business and get answers straight from their Abacum data. Abacum describes itself there as "the AI-native business planning platform." For Priya, the practical point is where the answers come from: the Abacum data itself is what Claude draws on when she asks.